**How can I tell where my hosted agent got stuck?**

*Some of our Claude Agent SDK sessions just hang around for ages and I'd love to see what they're up to. Also curious whether I'd see the actual prompts in whatever monitoring I turn on.*

Use OpenTelemetry, set up through environment variables. Define them at the container or orchestrator level, and your `query()` calls will export spans, metrics, and log events to your collector, the service that receives telemetry. That data shows which tools ran, how long each took, and where a session stalled.

As for the prompts, you won't see them unless you ask for them. Prompt text and tool inputs are left out of the exports by default, and including them requires opt-in flags.